**Code review: adding the advisor tool to a Python agent**

The change adds Claude's advisor tool, a Messages API beta (header `advisor-tool-2026-03-01`) through which the executor model gets guidance from a stronger model. The agent already has a custom todo list tool and web search.

```python
tools = [
    {"type": "web_search_20250305", "name": "web_search", "max_uses": 5},
    {"type": "advisor_20260301", "name": "advisor", "model": "claude-opus-5-6"},
    {
        "name": "todo_list",
        "description": "Record the planned steps",
        "input_schema": {
            "type": "object",
            "properties": {"steps": {"type": "string"}},
        },
    },
]

def is_finished(response):
    return response.stop_reason != "tool_use"
```

**Approved: the tool list.** Server-side tools, the advisor and client tools belong together in a single `tools` array, as written here.

**Blocking: `is_finished`.** It treats `"pause_turn"` as completion. If an advisor call is left dangling and no client `tool_use` block awaits a result, the response stops with `"pause_turn"` and holds a `server_tool_use` block without a result. The advisor runs only on resumption, so the loop has to resume that turn.

**Check: mixed turns.** Suppose the executor leaves an advisor call pending and requests `todo_list` in the same turn. The stop reason is then `"tool_use"`, not `"pause_turn"`. The loop should not regard the missing advice as a failure. After it returns the `tool_result` blocks, the advisor call runs at the start of that request.

**Requested: a prompt sentence.** The `todo_list` tool is a planner, so the advisor's plan should feed it. Anthropic's suggested system prompt pushes for an early advisor call, but pointing at a specific planner tool is the developer's job. Please add a line such as "Call advisor before you write to todo_list."